**We never set effort in our requests. All Claude models fall back to `high` anyway, don't they?**

Only some do. On the Claude API, the effort parameter, which steers how much a model with adaptive thinking thinks, has a default that varies by model:

- `high`: Claude Opus 4.7 and Claude Fable 5.2
- `medium`: Claude Opus 5.6, Claude Sonnet 5.6 and Claude Haiku 5.5

This matters during a model swap. A request that omits effort runs at `high` on Claude Opus 4.7, and the same request pointed at Claude Opus 5.6 runs at `medium`. Set the value explicitly if you want a particular level. There is also a third case: when Anthropic's model comparison lists no default effort value for a model, that model does not support the effort parameter at all.